**Revocation ends a token's power but leaves its results: setup tokens on Claude Enterprise MCP tunnels**

The proxy (`mcp-proxy`) in an MCP tunnel stack needs a server certificate from a certificate authority (CA) that the tunnel trusts. Under the **Setup token** option, the stack's setup component creates both and adds the CA to the tunnel with an Owner's setup token, using the tunnel certificate API, which is in beta.

That token has finished its job once setup passes. A running Docker Compose install keeps a different credential, the connect token in `data/connect-token`, and neither the install nor its certificate renewals use the setup token. While the setup token is neither revoked nor expired, whoever holds it can add a CA to the tunnel or revoke one. It should therefore be revoked right after setup succeeds.

Revoking the token is only the first part of the cleanup, because a CA that the token added remains on the tunnel afterward. The full procedure runs once per setup token:

1. If the token is still unrevoked, an Owner (Owner or Primary Owner) revokes it under **Setup tokens** on the tunnel's page in claude.ai.
2. The engineer prints the CA fingerprint of each install of the tunnel.
3. The Owner compares those fingerprints with the **Certificates** list on the same page.

A network may also have a forward proxy with a CA of its own. That CA isn't expected in the comparison, so its absence is normal.

A tunnel that was given two setup tokens goes through the procedure twice. A tunnel for which no setup token was ever created skips it.